# Worked example: leaving a Claude Code session unattended

Priya often starts a long task in Claude Code and then leaves her desk. Two behaviors affect what she finds on her return.

**Questions that wait.** When Claude asks something through an `AskUserQuestion` dialog, the default setting of `"never"` holds the question until she answers. She wants Claude to continue without her, so she uses `askUserQuestionTimeout`. After the chosen idle period, the dialog auto-continues and submits whichever options she had already selected. The allowed strings are `"60s"`, `"5m"`, `"10m"`, and `"never"`, and she picks `"5m"`.

The key is scoped to user or managed settings, so her user file is the right home for it. The `/config` row **Question auto-continue timeout** writes to the same place. A colleague whose organization sets the key in managed settings does not see that row, because Claude Code hides it while managed settings or the `--settings` flag supply the value.

**A summary in place of the conversation.** Returning to a desktop app session that runs in WSL, Priya reads:

```text
Compacted using a summary written while you were away · turn off with "idleCompaction": false in settings.json
```

The VS Code extension's chat panel shows this notice too. It means idle compaction swapped her earlier conversation for a summary, which Claude works from now. No response is required, but she prefers to disable it. Since the session runs in WSL, she edits `~/.claude/settings.json` inside that distribution. Another settings file would also do.

```json
{
  "askUserQuestionTimeout": "5m",
  "idleCompaction": false
}
```

The `idleCompaction` key takes effect on Claude Code v2.1.290 or later.